**Code review: the opening of a `skill.md` file**

A teammate drafted a custom skill for Claude that builds sales reports with a Python script. A skill is a directory with at least a `skill.md` file, and the submitted file began as follows:

```markdown
# Sales report notes

---
name: Quarterly Sales Report Builder for the Northern Region Finance Team
description: Reports.
---
```

**Placement.** The YAML frontmatter, the metadata block holding the required `name` and `description` fields, must be the start of `skill.md`. The heading belongs below it.

**Name.** This field is a human-friendly name capped at 64 characters, in the manner of "Brand Guidelines". The draft runs to 67 characters and has to be shortened.

**Description.** One word is too little. Claude relies on this field to determine when to invoke the skill, so it should say what the skill does and when to use it. Up to 1,024 characters are allowed.

**Dependencies.** The script uses pandas. The `dependencies` field is optional, but it is where a skill lists the software packages that it requires, so it is worth adding here.

The revised version:

```markdown
---
name: Quarterly Sales Report
description: Build the quarterly sales report from regional sales data. Use when someone asks for the quarterly sales summary.
dependencies: python>=3.8, pandas>=1.5.0
---

# Sales report notes
```

The script can stay with the skill, since a skill may contain executable scripts, tools, reference files, and instructions for Claude alongside its metadata. Anyone who uses the skill needs code execution enabled.